**Getting new material into an investigation file**

An attorney running an internal investigation keeps receiving material: interview notes, batches of emails, records and files, personal notes or observations, and confirmations that Upjohn warnings were given. In Anthropic's claude-for-legal repository, the employment-legal plugin's internal-investigation skill takes these in through Mode 2, "Add data". Pasting the material starts it, as does saying "add to the [matter] investigation" or running `/employment-legal:investigation-add`. Two sorting questions come first. The skill asks for the matter only if more than one investigation folder exists, and asks which of the four data types applies only if context leaves that unclear.